**Troubleshooting failed Get Plugin Version requests (Claude Plugins API)**

This entry covers `GET /v1/organizations/plugins/{plugin_id}/versions/{version}`, with attention to the optional `organization_id` query parameter, which names the organization to read.

*The response is a 400.* Look at the format of `organization_id`. The parameter takes an organization's UUID or its `org_`-prefixed ID, and a value that is neither produces a 400.

*The response is a 404 although `organization_id` is well formed.* Three causes involve this parameter:

- The key is a `read:org_audit` or `read:compliance_org_data` key created for all of a parent organization's linked organizations, but the organization named is not a child of that parent.
- The organization named is one where the Plugins API is not available. The API serves Claude Enterprise organizations only, which excludes Claude Platform (Claude Console) organizations and any organization with HIPAA readiness enabled.
- The key is of any other kind, and the ID belongs to a different organization. Such keys may pass only their own organization's ID.

*The request has no `organization_id` at all.* Omitting it is not allowed for every key. A key with no organization of its own must include the parameter on every call.

*The headers may be incomplete.* Check for `anthropic-beta: ce-plugins-2026-09-01` and `anthropic-version`. The beta header is accepted but optional, so its absence alone is not a fault. A request that omits it must carry `anthropic-version` (for example `anthropic-version: 2026-10-21`), so a request with neither header needs fixing.